Phrases such as "redraft the policy", "draft the policy fix" and "mark up the policy" are the intended user triggers for one skill in Anthropic's regulatory-legal plugin, found in the anthropics/claude-for-legal repository. A handoff from gap-surfacer, when it passes along a policy gap for drafting, is the other trigger. The skill these cues lead to is `/policy-redraft`, and what the user supplies to it is either a tracker identifier or a written account of the gap, matching its argument hint `[GAP-ID or gap description]`.